`meetingsdk-auth-endpoint-sample` is Zoom's sample authentication backend for the Zoom Meeting SDK for Web, which requires a signature from such a backend. The Zoom plugin's Meeting SDK web reference sets it up by cloning the repository, copying `.env.example` to `.env`, editing `.env` to add the SDK credentials, and then installing and starting it:

```bash
git clone https://github.com/zoom/meetingsdk-auth-endpoint-sample --depth 1
cd meetingsdk-auth-endpoint-sample
cp .env.example .env
# Edit .env with your SDK credentials
npm install && npm run start
```